More than 40 static analyzers ("40+", in the wording of the Claude marketplace listing) sit alongside a specialized AI architecture in one code review plugin for Claude Code. A static analyzer inspects code without executing it. The stated aim is an outside check that looks at the code from a different perspective and finds edge cases, logic errors, security vulnerabilities and bugs. These are the listing's own claims for the plugin, which is named CodeRabbit.